`id` and `display_name` both label a control in Security posture results from Claude Platform's Compliance API, but only the first is stable. An `id` such as `directory_sync_enabled` is identical in every organization and never changes. The matching `display_name`, "Directory sync (SCIM)", is English text for people to read, and its wording can change. A Python index over a parsed response named `posture` therefore keys on the identifier:

```python
by_id = {c["id"]: c for c in posture["controls"]}
```